New to the job, a data curator is trying to learn how her group's pathology images are organized. Some sit in folders and some are gathered into larger collections, and she would like to know whether Claude has tools for that structure.

The Concentriq LS plugin for Claude, which connects Claude to Concentriq LS, provides six tools here. They come in pairs, a get tool and a list tool for each of three things: folders, image sets and image set groups.

```
get_folder            list_folders
get_image_set         list_image_sets
get_image_set_group   list_image_set_groups
```

Each get tool has a singular name and each list tool a plural one. Folders also appear in the plugin's Claude marketplace listing as something Claude can search, alongside repositories and cases. The listing says the plugin respects her existing Concentriq permissions.